# Pull request review: `cache_control` on a timestamp block

The change under review adds prompt caching to a Python service that calls the Claude Messages API with `claude-opus-5-6`. Prompt caching lets the API resume from a previously processed prompt prefix, and a `cache_control` marker (a breakpoint) sets where that prefix ends.

```python
import anthropic

client = anthropic.Anthropic()

response = client.messages.create(
    model="claude-opus-5-6",
    max_tokens=1024,
    system=[
        {"type": "text", "text": product_manual},
        {
            "type": "text",
            "text": f"Current time: {now}",
            "cache_control": {"type": "ephemeral"},
        },
    ],
    messages=[{"role": "user", "content": question}],
)
```

**Blocking: the marker is one block too late.** Putting `cache_control` here is safe, as it is anywhere in a prompt, but it will never produce a hit. The API writes to the cache only at the marked block, and the timestamp differs on every call, so each request creates a new entry. The incoming `question` would be an equally poor spot. Mark the last block that stays identical:

```python
system=[
    {
        "type": "text",
        "text": product_manual,
        "cache_control": {"type": "ephemeral"},
    },
    {"type": "text", "text": f"Current time: {now}"},
],
```

One breakpoint is sufficient here, since every later request reads the same manual entry.

**Question from the author: could this be simpler?** The easiest setup is automatic caching, a single top-level `cache_control={"type": "ephemeral"}` argument. It puts the breakpoint on the last cacheable block and advances it as a conversation grows, which suits multi-turn chats. This service needs the breakpoint ahead of the changing blocks, so an explicit breakpoint is the right tool. A prompt may carry up to 4 of them.

**Requested before merge.** Print `response.usage.model_dump_json()` for two consecutive calls. The first should report the manual under `cache_creation_input_tokens`, and the second under `cache_read_input_tokens`. Those two fields show whether a caching strategy is working.